Kwame, an account manager, has five questions out to a customer and time for one phone call. He also has a plant manager asking whether the job is worth pursuing. Waiting for all five replies is not an option.

The customer-inquiry-intake skill in the Claude for Manufacturing plugin scores bid or no-bid immediately, on what is known, and never waits for the customer's answers. Most requests for quote arrive with at least one gap, so a recommendation that blocked on answers would stall on nearly all of them.

While questions are open, the recommendation is marked provisional and names the specific unanswered questions that would change it, as in "if the material is 4140 rather than 4130 this becomes a no-bid." That tells Kwame and the estimator which answer to chase, so they need not chase all five equally.